**I use Claude Code with screen reader mode on. A colleague told me to try `/tui fullscreen`, but I got a message and nothing changed. Did I do something wrong?**

Nothing went wrong. With screen reader mode active, Claude Code always renders its output as plain scrolling text. The one exception is an attached background session. In any other session, running `/tui fullscreen` makes Claude Code print an explanation and stay as it is, which is the message you saw.

Your colleague's advice fits people outside screen reader mode, for whom fullscreen rendering fixes flicker and scroll jumps. That advice doesn't apply while screen reader mode is on.